**Surely a harmless `citations: null` on the compaction block gets ignored? My serializer adds it.**

The Claude API rejects it. In on-demand compaction (beta header `compact-2026-09-04`), a `compaction` block must go back exactly as returned, and extra fields produce a 400 like `messages.0.content.0.compaction.citations: Extra inputs are not permitted`.

In the Python SDK, use `client.beta.messages`. If you call `client.messages` and serialize blocks yourself, a plain `model_dump()` adds `citations: null` and `text: null`; use `to_dict()` or `model_dump(exclude_none=True)` instead.

Watch the block count too. A request holding more than one `compaction` block is also a 400, so after compacting a second time, send only the newest block.